**What a computer toolset driver receives and returns**

The computer toolset is a beta class in the Claude Python and TypeScript SDKs that connects Claude to a desktop through the computer use tool. You supply the driver: a subclass with one method per tool, such as `screenshot` or `left_click`, that operates the desktop. Each method has duties on the way in and on the way out.

*Input.* The SDK should not be treated as a validator. A driver inspects the fields it uses, and when it cannot carry out a call it raises `ToolError` in Python or throws it in TypeScript. The message reaches Claude, which can follow up with a corrected call. Three numeric fields in particular arrive with no ceiling from the SDK: `duration`, `repeat`, and `scroll_amount`. A `wait` lasting several minutes, a huge `repeat` or `scroll_amount`, or a point beyond the screenshot's edge should be refused with `ToolError`, not adjusted to a value that fits.

*Output.* The return value decides what Claude reads next:

| Tool | Return value | What reaches Claude |
| --- | --- | --- |
| `screenshot`, `zoom` | `BetaScreenshotResult` | A single image block |
| `cursor_position` | `BetaComputerCursorPositionResult` | Text in the form `X={x},Y={y}` |
| All the rest | Nothing, or one line of text | A brief confirmation, plus the line if there is one |

For the last row, a `left_click` method that returns nothing produces the confirmation `Clicked.` If the method returns a line, that line follows the confirmation as a separate text block.